**Q: If I disable the Built-in browser setting for Cowork, will that break the browser our developers use in Claude Code, or knock out the Chrome extension too?**

Neither is affected. On Team and Enterprise plans, turning off the Built-in browser setting in Organization settings means users can't open the browser built into the Claude Desktop app for Claude Cowork, and Claude can't use it. That is the full scope of the switch. The browser in Claude Code keeps working as before, and Claude in Chrome, the extension that works in users' own Chrome browsers, has its own controls under Organization settings > Claude in Chrome.